A game studio's dialogue tool keeps each character's conversation on a message thread and relies on the thread to hold the history. After Claude declines a scene, a backup model writes it and pauses partway. The developer finds that the backup's text is missing from the thread.

The tool uses server-side fallback with Resumable Messages (beta, header `resumption-2026-10-08`). In that setup, a message thread does not store a response that comes from the fallback model, so the thread alone cannot supply the paused scene.

To continue, resume with the token from the fallback model's paused response and send the full conversation. The tool therefore needs its own copy of the conversation. As with any paused turn under server-side fallback, keep `model` and `fallbacks` unchanged, and the fallback model that paused continues the turn.